BigCommerce Sales & CRO - Automations.app is a plugin listed in the Claude marketplace. Its job is to audit a BigCommerce store, starting from the store's URL, and find what is costing that store sales. The "CRO" in its name stands for conversion rate optimization, one of the topics that the plugin's skills cover.